**Why a plugin's install path differs after an update**

A marketplace plugin that Claude Code copies into its cache lives at a new path after each version change. The reason is the layout: every installed version has a separate directory, `cache/<marketplace>/<plugin>/<version>/`, under the plugins root (by default `~/.claude/plugins`). The `<version>` segment is the plugin's resolved version, and the `<plugin>` segment comes from the marketplace entry's name. The variable that refers to this directory, and therefore takes a different value for every version, is `${CLAUDE_PLUGIN_ROOT}`.